# Troubleshooting Claude Code on the Amazon Bedrock Mantle endpoint

Mantle is an Amazon Bedrock endpoint that Claude Code can use in place of, or next to, the Amazon Bedrock Invoke API. The entries below cover permissions, provider status and the model picker.

**An IAM identity that works with the Invoke API lacks access to Mantle.** Look at the action prefixes in its policy. The standard Claude Code policy lists `bedrock:` actions, and those don't apply to Mantle, whose actions start with `bedrock-mantle:`. Grant two of them: `bedrock-mantle:CreateInference`, which permits inference, and `bedrock-mantle:CountTokens`, which permits token counting.

**It isn't clear which provider the session uses.** Run `/status` in Claude Code. A provider line of `Amazon Bedrock (Mantle)` means that Mantle is active. `Amazon Bedrock + Amazon Bedrock (Mantle)` means that the Invoke API and Mantle are both active.

**A Mantle model isn't offered in `/model`.** Add its ID to `availableModels` in your settings file. Claude Code turns entries prefixed with `anthropic.` into custom picker options and sends the ones that fit the Mantle format to Mantle.

**Other models vanished after that edit.** The same setting restricts the picker to what it lists, so add the entries that you still want.

**The `haiku` option is gone.** Listing `anthropic.claude-haiku-4-5` removes the bare `haiku` alias. Both point to one model family, and the merge retains only the more specific of the two. Add version prefixes or full IDs for the versions that should stay selectable, and use a Mantle ID that your account has been granted:

```json
{
  "availableModels": ["opus", "sonnet", "claude-haiku-4-5", "anthropic.claude-haiku-4-5"]
}
```